**Q: A colleague told me that Pursuit, the public sector sales plugin for Claude, watches things like council meetings and budgets across well over a hundred thousand public bodies. Is that right?**

That matches Pursuit's own description. In its Claude marketplace listing, Pursuit says it monitors 170,000+ public sector entities. It names four kinds of material that it monitors: council meetings, budget documents, strategic plans and FOIA (Freedom of Information Act) procurement data. According to Pursuit, the purpose of this monitoring is to surface buying signals to go-to-market (GTM) teams that sell to the public sector. Both the 170,000+ count and the list of materials are Pursuit's claims.